**Why the text doesn't refresh by itself**

Luis, a finance analyst, knows his department's budget figure was updated ten minutes ago. The note above his message box in Claude Desktop on third-party (3P) still shows the old percentage, and he has been watching the idle window waiting for it to change.

The note is the status line, printed by a program his administrator set in `sessionStatusLine` (version 4.4212.0 or later). It has no timer. Claude Desktop runs the program at five moments:

- A session opens.
- Claude finishes a turn.
- A turn's result arrives.
- The user picks another model.
- The app regains focus.

New data shows the next time one of these happens. Luis clicks into his spreadsheet and then back into Claude Desktop. The app regains focus, the program runs again, and the current percentage appears.